Hannah administers developer laptops for an engineering department where Claude Code installs are of mixed ages. Before announcing which models people may pick, she needs to know how recent each install must be.

Claude Code has a minimum version for each of these models:

- Opus 4.7 needs v2.1.111 or later.
- Opus 4.8 needs v2.1.154 or later.
- Sonnet 5 needs v2.1.197 or later.
- Opus 5 needs v2.1.219 or later.
- Opus 5.5 needs v2.1.280 or later.
- Sonnet 5.5 needs v2.1.284 or later.

An install below the minimum sends a thinking configuration the model no longer accepts, and the request fails with a 400 error containing `"thinking.type.enabled" is not supported for this model`. Affected developers run `claude update` and restart. Machines on the stable release channel may have to move to the latest channel before the update reaches these versions.